A wind farm operator describes its Claude projects in great detail: turbine model, site, contractor, phase and more. After the newest labels were bundled into one large request, the response became a plain `400` with nothing under `details`.

Claude Platform's Admin API for project tags (beta, header `ce-project-tags-2026-10-09`) puts a cause in `error.details.error_code` for many `400` errors, but not for all of them. When the code is missing, work through these checks:

- Is the request body malformed?
- Is a query parameter malformed?
- Does the request hold more tag keys than the limit for one request allows?
- Does it break the limit on tags on a project?

Given the bigger request, the last two deserve attention first. An ID without a prefix that the endpoint expects, such as the one in a classic project's URL, produces the same kind of error.